A hobbyist programmer on Claude Pro has hooked Claude up to a local MCP server that reads her notes, and she wants to rate a helpful answer. She hesitates, worried that clicking the rating would send everything the server returned. Feedback given through the thumbs up/down button on consumer plans such as Claude Free, Pro and Max does not include raw content from connectors, and that exclusion covers remote and local MCP servers as well as services like Google Drive. The exception is anything directly copied into the conversation, which may be included. If she pasted a note into the chat herself, that text can be part of the feedback, since Anthropic stores the entire related conversation for up to 5 years.